Starting or sharing a Zoom Cobrowse session is done by the SDK running in the customer's browser, and it uses a token for that job. The token belongs to the first of Cobrowse's two roles, the customer session, which carries the value `role_type=1`. The cobrowse-sdk skill of the Zoom plugin, in Anthropic's knowledge-work-plugins repository, names it the customer token and treats it as separate from the agent token (`role_type=2`).